Finding the top issues in a large eval of a Claude application comes down to clustering audit results by flag type and citing example case IDs. The structured reply from each per-case auditor call supports this. It identifies the case in `case_id` and holds one entry per issue in `flags`, shaped like this:

```
"ambiguous": {"flagged": bool, "reason": "..."}
```

The same JSON also rates the whole case as `"ok"`, `"review"` or `"broken"`, and that rating is stored under the key `overall`.